Closing the gap between what a user wants done and the command-line skill needed to do it is the stated aim of one Claude marketplace extension. Its listing says the interface understands the user's intent, handles complexity automatically and still gives full command-line power. The extension making this claim is Desktop Commander, which gives Claude access to local files and the terminal.